**What did the NTIA's leadership think of the "State of Electronic Music" report after Claude was used on it?**

Michael Kill, CEO of the Night Time Industries Association (NTIA), spoke to the report's breadth. In Anthropic's case study on Audience Strategies, the company that produces the annual report in partnership with the NTIA, he said, "The report now truly represents the full spectrum of the electronic music ecosystem." Kill noted that this broader representation gives the report additional credibility with policymakers. The case study ties the wider coverage to Claude, which helped the Audience Strategies team include more voices from underrepresented communities and emerging scenes.